**Seed lists in the S&P Global funding-digest skill**

The GitHub repository anthropics/financial-services includes a partner-built S&P Global plugin, and that plugin's funding-digest skill carries a reference file named `sector-seeds.md`, titled "Sector Seed Companies Reference". The file handles one situation: a user names a sector but no particular companies. It supplies seeds, meaning known companies from which the skill bootstraps a company universe, the set of firms that its queries will cover.

Seeds are arranged under five sectors, each split into sub-sectors:

- **Technology / Software:** AI / Machine Learning, Cybersecurity, Cloud Infrastructure / DevTools, Fintech, Vertical SaaS
- **Healthcare / Life Sciences:** Biotech / Pharma, Digital Health, Medical Devices
- **Energy / Climate:** Climate Tech, Clean Energy
- **Consumer:** E-Commerce / Marketplace, Consumer Social / Media
- **Industrials / Logistics:** Logistics / Supply Chain, Robotics / Automation, Space / Aerospace

A seed list is never the finished universe. Claude is told always to expand it with the tool `get_competitors_from_identifiers` and to validate it with `get_info_from_identifiers`. The reference states that every seed has been validated against S&P Global's identifier system, and it asks that a seed which fails to resolve be retried under the alias shown in parentheses before it is dropped.

Two limits of coverage shape how the lists are used. They skew toward companies based in the United States, which makes the competitor expansion step especially important when a user filters by geography, such as Europe or Asia. They also omit niche sub-sectors, and for those Claude asks the user for 2–3 example companies to serve as seeds.